**Q: Events from my MCP push stream each have a `cursor`, except for one event type where it's always null. And the events I poll don't have one at all. Is something inconsistent here?**

All three observations match the MCP Events extension (SEP-3415, Final, created 2026-10-05). On an `EventOccurrence`, the object for one delivered event, `cursor` is an optional field holding a string or `null`. It marks the subscription position after that event, which lets a client resume after a disconnect.

Only push and webhook delivery put the cursor on the event. Poll carries it at the response level instead, beside `events[]` in the `events/poll` result. A `null` value means that the event type does not support replay, which is optional per event type.